Windows users find Anthropic profile files under `%APPDATA%\Anthropic`, while macOS and Linux users find them under `~/.config/anthropic`. These are the Claude SDK's default configuration directories. A container that keeps its profiles somewhere else can point the SDK to that path with an environment variable that takes priority over both defaults:

```bash
export ANTHROPIC_CONFIG_DIR=/app/anthropic-config
```